**Can Claude be trusted to wait for the check before paying?**

An application shouldn't depend on that. While a slow check is still in progress, Claude carries on with other work, and a payment call can reach the application before the check has passed. Deploys and refunds have the same exposure. The requirement belongs in application code, which is the primary protection, and not in how Claude interprets what a tool returned. This holds for async tools on the Claude Messages API, where a call stays open after a `"running"` result until the application sends the outcome.